**I opened a shell in my container and the Claude Code binary is definitely there. Why does my Claude Agent SDK service still fail to start it?**

Being present in the image is not enough for the CLI to launch. Claude Code cannot start from a binary that doesn't match the container's architecture or its libc, the C standard library the image uses. It also cannot start from a file that lost its execute permission during the image build. For a deployed Claude Agent SDK service in TypeScript or Python, check that the binary matches the container on both counts, then confirm the file is still executable in the built image.